**Q: I'm setting up support contacts for Claude Enterprise and there's a checkbox about Admins and Owners. What does it actually change?**

That checkbox, Always include Admins and Owners, controls whether your organization's Admins and Owners can reach Anthropic's human support team. When you check it while configuring support contacts, human support extends to all Admins and Owners, in addition to members of the groups you've designated. Unchecking it removes that human support access for Admins and Owners. The box was set to be checked by default when the Support contacts setting launched. Primary Owners and Owners on the Enterprise plan can change it in organization settings; save your changes afterward.